**`bypassPermissions` mode in Claude Code**

`bypassPermissions` is the Claude Code permission mode that skips most permission prompts and most safety checks. It sits at the opposite end of the range from Manual mode, where you approve most edits and commands yourself. Because so little stands between Claude and the actions it takes, the mode only makes sense in an isolated container or virtual machine. Deny rules are one thing that still holds: they apply in every permission mode, `bypassPermissions` included.